A computer science student plans a weekend project: a small browser app where classmates can see and hear each other in an interface he designs. Before writing code, he wants a checklist of what he must have ready.

The `build-zoom-video-sdk-app` skill, part of the Zoom plugin in Anthropic's knowledge-work-plugins repository, lists three prerequisites for working with the Zoom Video SDK, Zoom's kit for fully custom video sessions:

- Zoom Video SDK credentials from the Zoom Marketplace
- an SDK Key and Secret
- a web development environment

So his first step is to obtain Video SDK credentials from the Marketplace and have the key and secret at hand, then set up his web tooling. If he gets stuck on OAuth or signatures, the same skill directs him to the plugin's `zoom-oauth` skill for authentication flows.